**Five parts of a threat model, one fixed layout**

A threat model asks what could go wrong with a system, who would do it, and which outcomes matter. To answer in a consistent form, the agent describes the system's context, lists its assets, maps entry points and trust boundaries, enumerates threats, and ends with open questions. Those five parts, numbered 1 to 5 under the Markdown title `# Threat Model: <system name>`, make up the schema used by the vulnerability detection agent in the Claude Cookbook. That recipe was published on April 22, 2026, uses the Python Claude Agent SDK, and was written for `claude-opus-4-7`.